Wen set an environment variable long ago to cut down the network traffic from Claude Code on her workstation, then forgot about it. Today a plugin update leaves its helpers missing. After the `still unresolved` list of names, she reads:

```text
Dependencies are not installed while non-essential traffic is turned off.
```

The variable is `CLAUDE_CODE_DISABLE_NONESSENTIAL_TRAFFIC`. When it is set, a Claude Code plugin update installs no dependencies, meaning the other plugins that the updated plugin declares it needs. The `still unresolved` list names the dependencies that aren't met.

The fix is to install them explicitly. In her shell, Wen runs one command for each listed dependency, filling in its name and the marketplace, or plugin catalog, it comes from:

```shell
claude plugin install <dep>@<marketplace>
```

Her list shows two names, so she runs the command twice.